**Q: What's a "medical chronology" in the cases Eve Legal handles, and why was building one so much work?**

A medical chronology includes the ledger of a client's injuries, the treatment timeline, what it cost, and what came after. The effort comes from the volume and state of the raw material. According to Anthropic's case study on Eve Legal, an AI-native platform for plaintiff-side law firms, a single personal injury case file arrives as anywhere from 2,000 to 100,000 pages of unstructured records. A paralegal previously analyzed those records line by line to build the chronology. On Eve's platform, Claude extracts the contents of each new document and builds them into the chronology.